Compared with the deprecated Claude Opus 4.5, its recommended replacement Claude Opus 5.6 differs on these specifications:

| Specification | Claude Opus 4.5 | Claude Opus 5.6 |
| :---- | :---- | :---- |
| Base input price per million tokens | $5 | $4 |
| Base output price per million tokens | $25 | $20 |
| Context window | 200K tokens | 1M tokens |
| Max output (synchronous Messages API) | 64K tokens | 128K tokens |
| Reliable knowledge cutoff | May 2025 | October 2026 |

The reliable knowledge cutoff is the date through which a model's knowledge is most extensive and reliable.